**Q: How is the bid comparison page in Claude for Manufacturing laid out? I'd like to know what my buyers will see first.**

They see the recommendation first. The `supplier-quote-request` skill fixes five parts, in this order:

1. The provisional recommendation: the bid, the reason, the main tradeoff, and every requirement still open before an award.
2. The next step, put as a question.
3. The comparison table for each quantity break, with its Readiness column.
4. Draft supplier emails, not sent.
5. Detail that is collapsible but never removed: the per-prerequisite readiness evidence, the figures block and calculations, the bid records summary, and the sources.